A legal operations manager already pays for a contract-review tool and asks whether Claude will duplicate it on hundreds of agreements. The diligence-issue-extraction skill in Anthropic's claude-for-legal corporate-legal plugin divides the work. If Luminance or Kira is in use according to the practice configuration at `~/.claude/plugins/config/claude-for-legal/corporate-legal/CLAUDE.md`, the skill hands bulk contract review to the ai-tool-handoff skill, and high-volume clause extraction goes to Luminance or Kira. It keeps the nuanced documents: side letters, amendments, and anything the AI tool struggles with. The skill states that it does not replace bulk AI review and says of itself, "This skill is for the judgment layer." Its steps tell Claude to check `ai-tool-handoff` first and hand off when the category is bulk and the tool is configured.